# Before and after: what general availability of 1M context changed

Anthropic's move of the 1M-token context window to general availability for Claude Opus 4.6 and Claude Sonnet 4.6 altered several practical details. The table sets the earlier arrangement beside the new one.

| Area | Before | With general availability |
|---|---|---|
| Media per request | 100 images or PDF pages | Up to 600 images or PDF pages, six times as many |
| Beta header | Some developers were sending one | Not required, and ignored if sent |
| 1M context in Claude Code | Required extra usage | Included for Max, Ultra, Team, and Enterprise users on Opus 4.6 |
| Handling very long material | Engineering work, lossy summarization, context clearing | No longer needed, according to Anthropic |

On media, the higher limit was available at announcement natively on the Claude Platform, on Microsoft Foundry, and on Google Cloud's Vertex AI.

As for the header, requests over 200K tokens work automatically. Because an existing beta header is simply ignored, developers who already send it have no code changes to make.

In Claude Code, Opus 4.6 sessions on the four listed plans can use the full window automatically. Anthropic said this means fewer compactions (the step that shrinks a session's context, losing detail) and more of the conversation kept intact.

The last row is Anthropic's own claim. The company said users can load an entire codebase, thousands of pages of contracts, or a long-running agent's full trace, including tool calls, observations, and intermediate reasoning, and work with it directly.